**Q: Hanover Park plugin for Claude: fund-level data only, right? Nothing on single companies or investors?**

No, it goes further than funds. The Hanover Park plugin for Claude lets users view and work with their investment data across three things: funds, specific companies and LPs (limited partners). A user can therefore work in Claude with data about a particular company or about LPs, as well as with data about a fund. The plugin's tool names reflect the same spread, with get_fund_performance referring to funds, get_portfolio_company to companies and get_investor to investors.